**Finding out why a bucket registration failed**

A failed attempt to register an Amazon S3 or Google Cloud Storage bucket as External Storage with the Claude API can take two forms. It can be one of the general HTTP errors that every method may return, or it can be an error specific to the beta Create External Storage endpoint (`POST /v1/organizations/external_storage`, beta header `efs-2026-10-01`). Because several of the specific errors share HTTP status 400, the status alone doesn't identify them. To tell them apart, read the code from the response body at `error.details.error_code`.